A company's operating history comes first among the charts and tables of the earnings preview. Eight quarters of revenue and diluted EPS are drawn as combined bars and line, and eight quarters of gross and operating margin as two lines. Year-over-year revenue growth follows as bars colored green or red. A table then breaks revenue down by business segment, showing latest-quarter revenue in $M, share of total and y/y change. These are Figures 1 through 4, in that order, of S&P Global's earnings-preview-single skill, where each figure is titled, numbered in sequence and given a source line.